Code Review, a feature of Claude Code, starts work when a pull request (PR) is opened. It dispatches a team of agents that look for bugs in parallel, verify the bugs to filter out false positives, and rank the bugs by severity. The result lands on the PR in two forms: a single high-signal overview comment, plus in-line comments for specific bugs.